An impatient double-click on "Save" in a camping-gear rental shop's admin page fires two changes to the same Claude API resource at nearly the same moment. One of them comes back with HTTP 409.

The error type is `conflict_error`: the request clashes with the resource's current state. Typical causes are a resource that was modified concurrently, as here, or a value that must be unique and is already in use.

The order of steps is to resolve the conflict and then retry the request. For a concurrent change, the admin page looks at the resource's present state and decides whether its update still applies. For a duplicate, it picks an unused value. The SDK by default retries a 409 up to two times, unless the response's `x-should-retry` header is `false`, but those repeats don't choose a different value for you.